**OpenSEO: An SEO Plugin in the Claude Marketplace**

Search engine optimization (SEO) is the work of improving how a website appears in search engine results. OpenSEO is a plugin for this work, listed in the Claude marketplace on claude.com. Its tagline is "SEO made simple," and its listing carries an "Add to Claude" link for adding the plugin.

The listing makes its case in one sentence: "Without quality data, AI gives generic advice." That statement is the listing's own argument, and it comes just before the description of who the plugin is for and what it does.

On the question of audience, the listing names entrepreneurs who are doing SEO for the first time and says that OpenSEO is approachable for them. It adds that the product is "powerful to grow with you as you learn," so the claim covers beginners as well as people whose skills have developed.

Four kinds of work are named directly:

- **Keyword research**, the study of the terms that people type into search engines.
- **Competitor research**, the study of other sites that compete for the same searches.
- **Backlinks**, which are links from other websites to a given site.
- **Site audits**, which are reviews of a website for problems.

These four are not presented as a complete list, because the listing follows them with "and much more." OpenSEO also connects with what the listing calls popular integrations, and the examples that it gives are Google Search Console and Google Analytics.